**Tallying tool calls by permission outcome**

Say a dashboard counts how many built-in and MCP tool calls in a Claude Managed Agents session fell into each permission category. There are three buckets to create: `allow`, `ask` and `deny`. The data sits on the `agent.tool_use` events (built-in tools) and the `agent.mcp_tool_use` events (MCP tools), in the field named `evaluated_permission`. Most such events also bring an `evaluation` field, though the dashboard should not assume every one has it.